**Seventy percent more tokens for a statistical tie**

Imagine two eval runs on the same Claude model, one using 1.7× the tokens of the other, with scores too close to separate. That occurred in one measured model family. The costlier run even landed slightly lower, though with noise measured at roughly ±6 on these single-run screens, the gap carries no meaning. The only change between them was the effort notch, high against low. Evidence like this is why quality is described as only weakly monotone along the effort axis.